**`ERROR`, `UNSET`, and `anthropic.message.stop_reason` in Claude span alerts**

`ERROR` span status is one of two signals to alert on when monitoring Claude's OpenTelemetry spans (beta) in production. The other is the attribute value `anthropic.message.stop_reason=max_tokens`. `UNSET` status on stream and event-stream spans is normal and needs no alert. For example, every `anthropic.sessions.events.stream` span from a Managed Agents session ends `UNSET`, because an event stream has no natural end and closing it counts as a cancel rather than a success.